**What should my tests assert about the tab list my browser driver reports to Claude? I figured the SDK validates it, so maybe nothing.**

Write the tests, because the SDK leaves most of that unchecked. Your driver supplies the state report through the `_browser_state` method in Python or `browserState` in TypeScript, for the beta browser toolset. The Claude API has rules for that report about unique tab IDs, the number of tabs, and having one active tab, and it rejects a report that breaks them. The SDK never verifies that IDs are unique or counts the tabs, and it doesn't always verify that one tab is active. A faulty report can therefore pass through the SDK and fail at the API.